"Can I cover payroll this month?" is a question Claude can answer from QuickBooks by checking cash against payroll and bills. "Which customers owe me money?" helps with late invoices, and Claude can then draft a reminder email. A user can also request profit and loss or cash flow and follow up on whatever seems off, or begin with "Catch me up on my books for November." These requests work through the Intuit QuickBooks plugin in Claude, offered in the United States; certain features vary with the QuickBooks plan.